City council meeting transcripts vary wildly in length: some are a few pages, others run all day. A civic-tech volunteer extracting action items from them in bulk wants to compare two Claude Haiku models and is unsure whether long transcripts change the math.

With the Batch API, Claude's asynchronous option at 50 percent off, Claude Haiku 4.5 has one rate: $0.50 input and $2.50 output per million tokens. Claude Haiku 5.5 has two rates, chosen by prompt length:

- Prompts up to 100,000 tokens: $0.05 input, $0.25 output.
- Prompts over 100,000 tokens: $0.25 input, $1.25 output.

On Haiku 5.5, prompt length counts all input tokens in the request, including cache reads and cache writes, and each request is priced on its own. A marathon session's transcript therefore pays five times the short-prompt rate, which is still half of the Haiku 4.5 batch price.